Ines manages integrations at a research lab where Claude reaches both an in-house gateway and Google Cloud. Her gateway logs show the same token on request after request, and she assumes that the team's authorization server will see the same repetition.

Claude Tag's federated agent access treats these targets differently. With a gateway, Claude reuses one token for a session's requests for about five minutes, or until the gateway answers 401, so the token ID (`jti`) repeats. Google Cloud and an authorization server receive the token in an exchange instead, and each sees a token once per exchange.

So Ines expects repeated `jti` values in the gateway's logs, where per-request replay detection doesn't belong, but not the same pattern at Google Cloud or at the authorization server.